**Pairing the Claude Tag BigQuery connector with a plugin**

The Claude Tag BigQuery connector gives Claude access to BigQuery's HTTP API, and it should be paired with a plugin that covers BigQuery. The plugin is what tells Claude how to form and run queries. An admin adds it on the **Skills and plugins** tab of the Claude Tag admin settings. If no such plugin is added, Claude can still reach the API, but it has to work out the request shape on its own.